If engineers can onboard to a new codebase in hours instead of weeks, a business could move them on demand onto tasks that call for deep knowledge of that code. It could also bring in specialists for particular challenges and reassign people without the productivity dip that traditionally follows. Anthropic envisions this as a future way of resourcing projects, and its 2026 Agentic Coding Trends Report names it dynamic "surge" staffing.